A Week-of-<date> folder serves as the working folder for week-ahead prep in Claude Cowork. The user creates it, for example as `Planning / Week-of-2026-04-27`, and points Claude at it. The week-ahead doc, each meeting's agenda and any prep notes added during the week all land there together. Because everything accumulates in one place, a retro on Friday can read straight from that folder.